The `lifecycle` blocks in the Terraform file for a Claude Enterprise Frontier Safeguards (EFS) S3 bucket protect the KMS key, the bucket, its settings and its policy:

```hcl
lifecycle {
  prevent_destroy = true
}
```

While those resource blocks remain in the file, Terraform rejects every plan that would delete or replace them, even `terraform destroy`. The protection goes away with the block: remove one, and the next apply destroys the resource it described. To keep the resources in AWS while ending Terraform's management of them, run `terraform state rm` on each one first.